**I assumed the quote-build sheet gives one setup figure and one cycle time per operation. Is that how it works?**

No. The internal cost sheet in the Claude for Manufacturing plugin's quote-build skill shows setup hours (Setup h) and run minutes per piece (Run min/pc) as low / expected / high, and each bound names its source. Two further columns add cross-checks. An operation's basis is the highest available rung on the skill's hours ladder, which ranks sources such as routings, closed-job actuals and geometry. The Other rungs column lists every other rung with its setup, its run and its variance against that basis. Variance drivers names what causes the differences, and any assumed plant values among the drivers are tagged as assumed.